A company that grades programming assignments runs an agent for each student submission. All the runs share one long-lived container, so files left behind by one student's run show up in the next, and a single runaway loop slows everyone down. The team has been writing cleanup scripts to wipe directories between runs.

Claude Managed Agents has a self-hosted deployment pattern for this, called sandbox-per-session. Every session starts in a fresh sandbox, and that sandbox can be given a filesystem, resource limits, and network controls of its own. With one session per submission, each grading run begins clean and can be capped separately from the others.

Managed Agents is a beta feature, used with the beta header `managed-agents-2026-04-01`. The beta is offered on the Claude API and on Claude Platform on AWS.